**Q: Someone mentioned "transformers" in a talk about Claude. Is that a type of chip or server hardware?**

No, the term refers to the transformer architecture, which is an algorithmic breakthrough and not a piece of hardware. It is one of the advances that helped make large language models (LLMs) like Claude possible. Computing power is a separate ingredient in that story: LLMs like Claude came from algorithmic breakthroughs such as the transformer architecture, together with vast training datasets and powerful computing. When a speaker brings up transformers in connection with Claude, they are pointing to the algorithmic side. Claude Academy's "Generative AI fundamentals" lesson, in the AI Fluency Framework Foundations course, includes the transformer architecture in its account of how LLMs came about.